# Two Error Channels in the MCP Tasks Extension

SEP-2663, the Tasks Extension proposal for the Model Context Protocol (MCP), was created on 2026-04-27 and has Final status. It records the design as accepted, and the current MCP specification is authoritative for any later changes. Under the extension, a server may answer `tools/call` with a task, an asynchronous handle identified by a `taskId`. The client reads the task with `tasks/get`, supplies input with `tasks/update` and cancels with `tasks/cancel`.

Errors travel through two mechanisms. Protocol errors are standard JSON-RPC errors covering protocol-level issues. Task execution errors arise while the underlying request runs, and they are reported through the task's status.

## The protocol error codes

| Code | Name | Case |
| - | - | - |
| `-32602` | Invalid params | The `taskId` is invalid or does not exist |
| `-32603` | Internal error | The server hits an internal error |
| `-32021` | Missing Required Client Capability | The client has not declared the tasks extension |

The requirement for `-32602` varies by method. A server MUST return it for `tasks/get`, while for `tasks/update` and `tasks/cancel` it only SHOULD.

Code `-32021` is mandatory in two situations. A server MUST return it when a non-declaring client sends `tasks/get`, `tasks/update` or `tasks/cancel`, and also when such a client requests task notifications on `subscriptions/listen`.

Internal errors MUST be returned as `-32603`. Whatever the code, servers SHOULD write an informative message describing the cause, such as "Failed to retrieve task: Task not found".